`client.beta.deployments.archive()` in the Python SDK archives a scheduled deployment, the Claude Managed Agents (beta) resource that starts agent sessions on a cron schedule. Archiving is terminal. The schedule ends, and the deployment cannot be modified afterward. That sets it apart from pausing, which only suppresses scheduled triggers until the deployment is unpaused.

```python
client.beta.deployments.archive(deployment.id)
```